Just after Claude asks to read a thermostat, a smart-home agent notices its history is long and requests a summary on the spot. The call is rejected.

The agent is using on-demand compaction, a Claude API beta (`compact-2026-09-04` header) that condenses a conversation into a signed `compaction` block. The API turns the request down when the last `assistant` turn finishes with a tool call that has no results yet. The agent must run the thermostat tool, send that turn's tool results, and compact afterward.

The compaction request also needs the system prompt and tool definitions that the rest of the conversation uses. The summarization call reads those definitions and never runs a tool. Changing or dropping them has a price on a model with preserved thinking: the mismatch invalidates the thinking in whichever turns the agent keeps.